An estimator at a job shop has three lines to quote. One part has a routing for its current revision, one has a routing only for an older revision, and one has none. She wonders which lines need a CAD model.

Claude for Manufacturing's rfq-to-quote skill decides this per line, after step 6 has run and before step 7, the design step that builds an internal estimating model.

- **Current-revision routing:** step 7 is skipped and the routing is the basis. A model is built only if she asks for a cross-check, and Claude says which it is. The line still stops at Gate 3, the estimator's review.
- **Routing only for another revision:** it is superseded. The line is treated as having no routing, and the superseded routing is named so nobody prices from it.
- **No routing:** step 7 runs.

Her second and third lines therefore get models.